**Sharing a brand with a whole organization in Claude Desktop on 3P**

To give all users that an admin's settings reach the same brand for designs and decks, the admin of Claude Desktop on third-party (3P) packages the design system as a plugin in a plugin marketplace. A Git repository works: `.claude-plugin/marketplace.json` sits at its root, and a plugin folder such as `acme-design-system/` holds `.claude-plugin/plugin.json` and the brand files. Two design systems need two plugins. The brand files (`README.md`, `tokens.json`, `tokens.css`, `fonts/`, `assets/`) go in a subfolder named exactly `design-system`. If a design system appears but Claude can't read it, that name is the thing to check.